When a Claude message batch has ended and its output needs to be fetched in C#, a natural guess for the call would be `Results`. That method does not exist in the Anthropic C# SDK. For the Message Batches API, the call that hands back the results is `client.Messages.Batches.ResultsStreaming(batch.ID)`, where `client` is an `AnthropicClient` and `batch` is the batch being read.

```csharp
// Correct method name: ResultsStreaming (there is no Results)
await foreach (var item in client.Messages.Batches.ResultsStreaming(batch.ID))
{
    Console.WriteLine(item.CustomID);
}
```